**Reaching the Claude API from GitHub Actions with no stored key**

An organization that wants neither an API key nor an OAuth token sitting in its Actions secrets can let each workflow prove its identity with its GitHub OpenID Connect (OIDC) token. The Claude Code GitHub Action trades that token for Claude API access by way of a service account in the Claude Console. Even a workflow that supplies its own `github_token` has to be granted:

```yaml
id-token: write
```

This method is called workload identity federation.